**No error, no thinking: toggling between tool results**

*I believed the Claude API would reject any thinking configuration it couldn't honor. My agent adjusts the thinking setting after the second tool result, the request succeeds, and there's no thinking block. How come?*

The API doesn't always reject it. If the thinking setting changes during a tool loop, meaning the run of tool calls and results inside one turn, the Claude API can drop thinking for that request and return no error. A successful response therefore doesn't confirm that your new setting took effect.

Change the setting between turns. Choose it before the turn begins, hold it steady while tool calls and results go back and forth, and apply a different one only once that turn has finished.